**Q: If I put a command in `sandbox.excludedCommands` in Claude Code, it still gets some lighter version of the sandbox, right? I was going to add a really broad pattern to stop the errors.**

No, there is no lighter version. Bash sandboxing normally limits where Claude's shell commands can write and which hosts (websites or servers) they can reach. A command that matches a pattern in `sandbox.excludedCommands` can run unsandboxed, and it then has the same access to files and hosts that you have.

For that reason, keep each pattern narrow. An entry such as `git fetch *` covers one Git subcommand and its arguments. A broad pattern lets many more commands run outside the sandbox with your full access, so add only patterns for the specific commands that fail.